With a proposal deadline close, Ingrid is staring at an empty section titled "Logic model" that calls for prose. She already has her environmental education program mapped in a Claude chat as a theory of change, meaning boxes from inputs to impact joined by arrows, and she has started retyping each box into sentences.

Claude can produce that draft. In the same conversation, Ingrid asks Claude to write the narrative version of the diagram, for instance: "Write the narrative version of this theory of change." Claude turns the boxes and arrows into paragraphs. What she gets is a starting draft for the logic model section of her proposal, which she then revises for the funder she is addressing.